Because analysts value companies on forward earnings, the S&P Global tear-sheet skill counts a trailing-only valuation table as a significant gap in any case where forward figures could have been retrieved. Claude is therefore required to include forward multiples when its tools return them. Only when they cannot be obtained may the table fall back to trailing numbers, marked "Fwd estimates N/A." The rule applies to the Valuation Snapshot on the Equity Research Tear Sheet.